Work that Claude does with server tools can stop before it is complete, because the server-tool loop is limited in how many iterations it runs. Returning the assistant content that you received lets the turn pick up again. The Claude Messages API flags this case by setting `stop_reason` to `pause_turn`. If the request enabled Resumable Messages (beta), continue according to the Resumable Messages steps rather than this standard approach.